The same handful of differences has been copied from one month's workbook to the next for a year at a car dealership, and the incoming senior accountant wants to know how to treat them. The reconciliation skill in Anthropic's finance plugin covers this with two practices. Follow-through means tracking open items to resolution: "do not just carry items forward indefinitely". Root cause analysis means that when a reconciling item, a difference between two balances being compared, keeps recurring, the underlying process issue should be investigated and fixed. The accountant would work each inherited item until it is resolved, then look into the process that keeps producing the repeated ones. The skill offers no financial advice, and qualified financial professionals should review reconciliations before sign-off.